Plugin-structure, a skill in the plugin-dev toolkit for Claude Code, covers six topics. These are plugin directory structure and organization; configuration of the `plugin.json` manifest; the organization of components, meaning commands, agents, skills and hooks; auto-discovery mechanisms; portable path references written with `${CLAUDE_PLUGIN_ROOT}`; and file naming conventions. The skill lives in the anthropics/claude-plugins-official repository on GitHub.